**`time_bucket_width`**

`time_bucket_width` sets the time buckets into which the Usage and Cost Analytics API (beta) splits Claude usage and cost results. It replaces `bucket_width` from the legacy Usage and Cost API, which defaulted to `1d`. The new parameter has no default: pass `time_bucket_width=1d` to keep daily rows, or omit it to get totals for the whole range. The Analytics cost endpoint also accepts `1m` and `1h` buckets, along with every filter.